**Beyond sending messages, which Claude API endpoints do I lose when Google operates the service? I'm porting some ops scripts.**

Five endpoints aren't offered on Claude Models on Google Cloud (Google managed): the Message Batches API, the Models API, the Admin API, the Compliance API, and the Usage and Cost API. A script that calls any of them won't carry over. The Messages API is supported.

Check your message requests for one more thing. Server-side fallback, which is the `fallbacks` parameter, isn't supported on this offering either. Use the client-side fallback pattern in its place.